Two different tokens are involved when code on Google Cloud reaches the Claude API through Workload Identity Federation. One is the identity token, which Google signs and the workload reads from its metadata server. The other is the short-lived access token, which is the credential used for the Claude API calls themselves. The workload gets from the first to the second by performing an exchange, and the endpoint for that exchange is `POST /v1/oauth/token`. Claude Models on Google Cloud (Anthropic managed) does not need this flow and uses Google Cloud credentials instead.